A strict rubric may call for more rounds of grading and revision than an Outcome in the Claude Managed Agents beta allows by default, which is 3. The cap can be raised as far as 20. For its cited research brief, the Claude Cookbook chooses 5 so that the writer agent has room to meet demanding criteria. The setting that controls this cap is `max_iterations`, a field of the `user.define_outcome` event, written in the Python event dictionary as `"max_iterations": 5`.